The earnings-analysis skill's workflow in anthropics/financial-services advises Claude to search SEC filings by ticker symbol to find them reliably. Its reason is that the company name on a filing may differ from the common name, as with "Meta Platforms, Inc." versus "Facebook." The filing to look for is the most recent 10-Q, which is quarterly, or the 10-K, which is annual, when the quarter is Q4.